To watch every raw event that Claude sends during a streamed reply on Amazon Bedrock, a Python program needs only one call and one loop. The call passes the conversation list as `messages` and the Claude model's ID as `modelId`. The loop walks the returned stream and prints each event the moment it comes in, with no filtering by event type. The call is `converse_stream` on the Bedrock client:

```python
response = client.converse_stream(messages=messages, modelId=model_id)

for event in response["stream"]:
    print(event)
```